**Q: Any CSS pitfalls that the frontend-design skill calls out for the coding stage?**

Selector specificity is the one it raises. Specificity helps decide which CSS rule wins when several rules target the same element, and the frontend-design skill in anthropics/claude-plugins-official tells Claude to structure it carefully when writing code. The skill warns that it is easy to generate CSS classes that cancel each other out, especially with selectors like `.section` and `.cta`, which it describes as type-based and element-based respectively. It adds that this conflict often shows up in the padding and margin between sections.